A local newspaper's PHP publishing system generates headline suggestions with Claude. Editors complain that the button sometimes hangs, and the webmaster's only evidence is a home-made log line before and after each call.

The Anthropic PHP SDK can emit an OpenTelemetry span, a record of one operation, for each request that it sends. The install command names the SDK and Guzzle together:

```bash
composer require "anthropic-ai/sdk" "guzzlehttp/guzzle:^7"
```

Since this system doesn't use the OpenTelemetry SDK yet, the webmaster also runs the following, which provides it with a console exporter for printing spans:

```bash
composer require open-telemetry/sdk
```

That second command applies only to applications without the OpenTelemetry SDK. With the packages installed, the webmaster registers a tracer provider, the object that creates spans and passes them to an exporter. An OTLP exporter can then send the spans to an observability platform.